**Where a Skill is named in a Messages API call**

Which part of a Claude Messages API request says that Claude may build slides with the PowerPoint Agent Skill? The prompt in `messages` describes the task and `tools` turns on code execution, which every Skill needs. The Skills themselves are listed in a third place, an array that sets what Claude has available. In the Python SDK the argument reads:

```python
container={"skills": [{"type": "anthropic", "skill_id": "pptx", "version": "latest"}]}
```

That array is `container.skills`, nested under the request's `container` parameter.